`CLAUDE_CODE_GATEWAY_HINT_HEADERS` makes Claude Code send gateway hint headers. These headers classify each request so that an LLM gateway can make routing and scheduling decisions about it. The variable requires Claude Code v2.1.273 or later. It is one of the conditional variables of a gateway rollout, included when the organization's gateway reads the hint headers.